A small nonprofit staff covering several roles at once can ask Claude which skills its board lacks, then get outreach to candidates, an orientation packet for new members, and a plan for the next meeting's deck. The same staff can get a job post with interview guide and scoring rubric, a first-90-days plan, and handbook-based answers to staff questions, along with bandwidth-sized campaign plans, drafts in the organization's voice, and a second read on content. Anthropic groups these board, hiring, and marketing skills under "Extend your team" in the Claude for Nonprofits plugin.